**How do I get a list of my Managed Agents sessions when I'm running on Amazon Bedrock?**

Send a `GET` request to `/anthropic/v1/sessions`. This is the List Sessions endpoint for Managed Agents on Amazon Bedrock, part of the Claude API beta. It takes two optional headers, `anthropic-version` and `anthropic-beta`. The response holds a `data` array with one list item per session, along with the pagination cursors `next_page` and `prev_page`. A request signed with AWS credentials looks like this:

```bash
curl https://bedrock.$AWS_REGION.amazonaws.com/anthropic/v1/sessions \
    -H 'anthropic-version: 2026-10-21' \
    -H 'anthropic-beta: managed-agents-2026-04-01' \
    --aws-sigv4 "aws:amz:$AWS_REGION:bedrock" \
    --user "$AWS_ACCESS_KEY_ID:$AWS_SECRET_ACCESS_KEY" \
    -H "x-amz-security-token: $AWS_SESSION_TOKEN"
```